**Bedrock memory delete: is the content hash mandatory?**

No. On the Claude API's beta Delete a Memory endpoint for Amazon Bedrock, `expected_content_sha256` is an optional query parameter. Leave it out and the memory is deleted unconditionally, with no comparison against its current `content_sha256`:

```
DELETE /anthropic/v1/memory_stores/{memory_store_id}/memories/{memory_id}
```

That means a request without the hash removes the memory even if its content changed after you last looked at it. Supply the parameter (64 lowercase hexadecimal characters) only when you want the delete to depend on the content matching. In that case a mismatch produces HTTP status 409 and nothing is removed.